**Running out of memory during single-cell integration**

Too many cells is the stated cause when an scVI or scANVI integration of single-cell RNA-seq data fails with a memory error. Lowering the `batch_size` training argument and moving the work to a GPU are the suggested responses. This guidance is one row of the troubleshooting table in the scRNA-seq integration reference, `scrna_integration.md`, which belongs to the scvi-tools skill of Anthropic's bio-research plugin.